The `ReviewExpiryDays` period runs twice for a review file in an Enterprise Frontier Safeguards (EFS) S3 bucket. After the file expires, is replaced or is deleted, it remains as a noncurrent version for the same number of days again. That is what makes a case's earlier versions readable. Review summaries are the exception, with at most 3 days as a noncurrent version. Removing a review file immediately requires deleting all of its versions.